Last month's sales figure changed weeks after it was reported, and a controller wants the company's measures written down in a way that warns readers about this. The Key Metrics section of the example skill from `data-context-extractor`, part of the `data` plugin in Anthropic's repository anthropics/knowledge-work-plugins, documents each metric with a definition, SQL formula, source and caveats.

For the fictional ShopCo, Gross Merchandise Value (GMV) is the total value of all orders placed, computed as `SUM(order_total_gross)` from `CORE.FCT_ORDERS.order_total_gross`. This entry also gives a time grain: daily, aggregated to weekly or monthly. Its caveat is that it includes orders that may later be cancelled or returned.

Net Revenue is `SUM(order_total_gross - return_amount - discount_amount)` from `CORE.FCT_ORDERS`. Its caveat says returns can occur up to 90 days post-order and recommends `settled_revenue` for finalized numbers.